**Q:** New to Claude Platform OAuth. I assumed there's a single "Claude button" that handles everything. Right?

**A:** There are two. Claude Platform OAuth, which is in beta, gives you a sign-in button and a Linked billing button to add to your application. The first is for signing in with Claude, and the second is for Linked billing. It's easy to mistake them for one thing because they share the same design. What separates them is the wording and the link target: the sign-in button might read "Continue with Claude", while the billing one reads "Link your Claude organization", and each points at a different route on your back end. The beta might not be suitable for production use.